**Runbook: winding down a project group in Claude Enterprise**

Use this runbook when a project ends and its Claude Enterprise (claude.ai) group is no longer needed, or is needed by fewer people. The commands use the Admin API through the Anthropic Python SDK and an Enterprise Admin API key.

**Step 1. See who is affected.** This call needs `read:rbac_groups`.

```python
client = anthropic.Anthropic()
group_id = "rbac_group_01UvWxYzAbCdEfGhIjKlMn"

for member in client.beta.organization.rbac_groups.members.list(group_id, limit=100):
    print(f"{member.user_id}: {member.email}")
```

If you inspect raw pages from `GET /v1/organizations/rbac_groups/{rbac_group_id}/members`, trust `has_more`. People who are not currently in one of the enterprise's organizations are omitted, so a page shorter than `limit` may still report `has_more: true`.

**Step 2a. If some people stay on, remove the leavers.** Pass the user ID first and the group as a keyword, which is the reverse of `members.list` and `members.add`. The key needs `write:rbac_groups`.

```python
client.beta.organization.rbac_groups.members.remove(
    "user_01AbCdEfGhIjKlMnOpQrSt", rbac_group_id=group_id
)
```

Expect `rbac_group_id`, `user_id` and `type: "rbac_group_member_deleted"` in the response. The person keeps their place in the organization.

**Step 2b. If nobody stays on, delete the group.** Check two consequences beforehand. Everyone in the group loses the permissions that its attached roles granted, and any group spend limit ceases to cover them. No one is removed from their organization.

```python
deleted_group = client.beta.organization.rbac_groups.delete(group_id)
```

The SDK sends `DELETE /v1/organizations/rbac_groups/{rbac_group_id}`, which also requires `write:rbac_groups`, and success looks like `{"id": "rbac_group_01UvWxYzAbCdEfGhIjKlMn", "type": "rbac_group_deleted"}`.

**Stop condition.** A group with `source_type: "scim"` belongs to your identity provider. Steps 2a and 2b both return 400 for it.